**Reading the whole error after a failed SSH connection in Claude Desktop**

A failed SSH connection in Claude Desktop may be reported with a short reason after `Connection failed:`, or with nothing more than `Connection failed`. To read the error in full, there are two places to go. Beneath the **Test connection** button, open **Technical details**. On the error card that appears after the failure, select **View details**. Either route gives you the complete error text.